`tools` holds the tool configurations available to an agent in the beta Update Agent endpoint for Claude Managed Agents on Amazon Bedrock. The array is a full replacement with a maximum of 256 entries. Omit it to preserve the current tools, or send an empty array or null to clear them. Two tools, `web_fetch` and `web_search`, are not supported on Amazon Bedrock: if an entry in a tool configuration's `configs` list names either of them, the request fails with a 400 error.